How much Google-side work does it take to federate Cloud Run, Cloud Functions, App Engine, or Compute Engine (GCE) to the Claude API? Only the attachment of a dedicated, user-managed service account. Identity tokens, which Workload Identity Federation (WIF) exchanges for short-lived Claude API access tokens, are issued by Google automatically once such an account is attached. Google Kubernetes Engine (GKE) has slightly different steps. On Cloud Run, the attachment is made at deploy time with the `--service-account` flag:

```bash
gcloud run deploy my-service \
  --service-account inference-worker@my-project.iam.gserviceaccount.com
```